Before merging a branch, you may want its changes checked for injection flaws, authentication or authorization problems, and data exposure. Claude Code does this by comparing your branch against origin's default branch and analyzing the resulting diff for vulnerabilities. The command is `/security-review`. It needs an `origin` remote, and if it fails with an `ambiguous argument` error, the Claude Code error reference is the place to look.